A vice president at a boutique advisory firm is running four transactions at once, and last week a due date on the smallest one slipped past her unnoticed. She wants one place that shows every live deal and tells her what is coming due and what is already late.

The deal-tracker skill is written for this job. It belongs to the investment-banking plugin in Anthropic's GitHub repository anthropics/financial-services, at `plugins/vertical-plugins/investment-banking/skills/deal-tracker/SKILL.md`. The skill is a set of instructions for Claude to track multiple live deals, each with its milestones, deadlines, action items and status updates. It also maintains a deal pipeline view, so her four mandates appear together, and it surfaces both upcoming deadlines and overdue items. The overdue part addresses the kind of miss she had.